Agent builders trying out email through Claude can begin with the request "Claim yourself an email address and reply to whatever arrives," while anyone wanting a simple first try can say "Send me a test email and tell me the moment it's delivered." Both suggestions come from the Claude marketplace listing for Bird, a plugin that lets Claude send email, SMS and WhatsApp messages and run an agent's inbox.